# Decision guide: giving a Claude Enterprise MCP tunnel another install

An install is one deployment of the tunnel stack on a cluster or host, and a single MCP tunnel in Claude Enterprise can have several. These questions settle whether to add one and how.

**Is there a reason for a second install?** Add one if the tunnel should keep serving after a cluster or host stops. Add one also when the tunnel has to move: bring up the new install, and remove the old one afterward.

**Does the tunnel date from the research preview?** Its page in claude.ai tells you. Any of these signs marks a research preview tunnel:

- A **Beta** badge
- A **Beta token** label
- No **Connect tokens** section

For such a tunnel, read "Upgrading from research preview" before going further.

**Is the new install a cluster?** Read the best practices for several installs, and then deploy the Helm chart in three stages. Meet the Helm prerequisites, which cover the new cluster's IP allowlist entry and outbound connections. Decide the replica counts. Finally, run through the entire Helm setup from a new directory.

**Which replica count fits?** `gateway.replicaCount` starts at 2. Set it per cluster so that all installs together stay at three tunnel clients or fewer, counting one for each pod or host. Any existing cluster whose count changes needs that change applied.

**Is the new install a Docker Compose host that already has a tunnel stack?** When the existing stack runs from a directory named `mcp-tunnel`, give the added install a different install name. An identical name replaces the containers of that stack and can overwrite its files.